Replay coverage was high, with thinking sent back on most turns of the captured conversations, and the Claude API dropped no thinking block. For an agent on Claude Fable 5.1, whose preserved-thinking check binds each block to its original conversation, that pair of findings leaves no history edit to repair. Both parts are required, since the lack of drops is accepted only alongside replay on most turns. The audit has succeeded, and its stated outcome is "no changes recommended".